The financial data provider connectors in Claude for Financial Services, such as those for Daloopa and S&P Global, have two prerequisites. First, the organization needs Claude for Financial Services itself. Second, it needs valid licenses to connect to its preferred data providers. Both are required, so the Anthropic product alone is not enough to access a provider's data through these Model Context Protocol (MCP) connectors.